A spreadsheet of vendor costs at an architecture studio lists "Fable 5" beside one internal tool and "Mythos 5" beside another. The studio's only developer is about to start a third tool, which drafts building-specification text, and wonders whether to copy one of those entries.

Written without a minor number, those names mean the older-version models on the Claude API. Fable 5 has the model ID `claude-fable-5` and Mythos 5 has `claude-mythos-5`. Neither string is shorthand for the newest release in its family. Both models are still served, so the two existing tools have valid IDs. For new work, though, the preferred choice over either of them is Claude Fable 5.2, `claude-fable-5-2`, an active model with a 1M context window and 128K maximum output. The specification drafter starts on that ID.